Consultation threads kept appearing in a language-flashcard generator a week after its developer thought she had retired the second model. Her update had simply stopped mentioning it.

For a Claude Managed Agents agent (beta) whose `multiagent` block already has the type `multiagent_20261001`, an update that leaves `advisor` out keeps the advisor, the model that the primary thread consults mid-turn. Turning it off takes an explicit value in the update:

```json
{"multiagent": {"type": "multiagent_20261001", "advisor": {"type": "disabled"}}}
```

She should check the agent's current type first. This block is right only for an agent that already has `multiagent_20261001`. Sent to an agent on the older `coordinator` type, it is a change of type that replaces the whole block, dropping the `agents` list and leaving `subagents` and `workflows` at their defaults, which are on.